**`/crc/api_connectors` in the Zoom CRC API**

`/crc/api_connectors` is the path for listing and creating API connectors in the Zoom Conference Room Connector (CRC) API. Adding `{connectorId}` addresses one connector, which can then be retrieved, updated or deleted. The Zoom plugin's `crc.md` reference lists these operations, with their operation IDs, under the Api Connector tag:

```
GET    /crc/api_connectors                 GetListAPIConnectors
POST   /crc/api_connectors                 CreateAPIConnector
GET    /crc/api_connectors/{connectorId}   GetAPIConnector
PATCH  /crc/api_connectors/{connectorId}   UpdateAPIConnector
DELETE /crc/api_connectors/{connectorId}   DeleteAPIConnector
```